Birdwatchers submit shoreline photos to a survey app, which asks Claude where each bird is and draws a circle there. Since the app left Claude Haiku 4.5 for Claude Sonnet 5.6, circles miss the birds on big photos and token use per upload has climbed. Nothing in the logs shows an error.

Both symptoms trace to higher per-image limits. Moving to Claude Sonnet 5.6 from Claude Sonnet 4.6, Sonnet 4.5, Sonnet 4 or Haiku 4.5 raises the long-edge limit from 1,568 to 2,576 pixels and the visual token limit from 1,568 to 4,784.

On cost, a 2,000×1,500 image uses about 2.5 times as many tokens, so the estimate per photo needs redoing. On position, code that rescales point or bounding-box coordinates has to use 2,576 and 4,784. Rescaling with the lower limits can produce wrong coordinates, and no error flags it.